**Q: I'd love to spin up a Managed Agent from my terminal. Ideally I'd point Claude Code at a docs page, or at one of those Console templates. Possible?**

Both work through the `managed-agents-onboard` subcommand of Claude Code's bundled `/claude-api` skill. With no argument, `/claude-api managed-agents-onboard` walks you through creating a new Managed Agent. That form predates Claude Code v2.1.221.

Two more forms need v2.1.290 or later. With `managed-agents-onboard <url>`, Claude builds the Managed Agent that the page at the URL describes, such as a page in the Managed Agents docs. With `managed-agents-onboard <quickstart-name>`, it builds one of the Console's quickstart templates:

```text
/claude-api managed-agents-onboard deep-researcher
```

If you give one word that isn't a template name, Claude lists the valid names.